**Q: What format are the vault dates in Terraform, and how do I tell which vaults are archived?**

In the Anthropic Terraform provider (`anthropics/anthropic`, in public beta), each vault returned in `items` by the `anthropic_beta_vaults` data source has `created_at` and `updated_at`, both string timestamps in RFC 3339 format. A third string, `archived_at`, gives when the vault was archived and is null if the vault is not archived, so a null check separates the two groups. Archived vaults appear only when `include_archived` is `true`, since that argument defaults to `false`.

```hcl
data "anthropic_beta_vaults" "all" {
  include_archived = true
}

output "archived_ids" {
  value = [for v in data.anthropic_beta_vaults.all.items : v.id if v.archived_at != null]
}
```